To test a curriculum tool offline, a developer needs a fake feed that mimics an agent checking hundreds of lesson plans against state standards. The real job is a workflow run in Claude Managed Agents (beta), meaning one execution of a program that the agent writes to run many agents. A typical successful run emits this on the session's event stream:

1. `workflow_run.created`, with the run's name and `phases`, followed by `workflow_run.status_running`.
2. Phase events, plus a `session.thread_created` carrying the run's `workflow_run_id` for each thread the run creates.
3. `workflow_run.status_ended` with `result: {"type": "completed"}`.
4. The agent's answer, and `session.status_idle` with `end_turn`.

The answer follows the run's end, so the test should check that the app keeps listening past step 3. The fixture covers only the typical case, since a run can also pause or fail.